**Why the status table has nine columns**

A score alone hides what a change costs. When a Claude-powered app is improved round by round against a fixed eval (the `/claude-api hillclimb` loop), the status table therefore records quality next to speed, output size, tool use and money. Its columns are round, change (one line), test, train, s/turn, out toks, tool calls, `$/run` and spend. Round 0 is the baseline. Later rows add a ratio to baseline, such as `(1.4×)`, to out toks, tool calls and `$/run`, and some cells also carry an `(up)` or `(down)` marker.

An illustrative three-row history shows the use of the extra columns:

- **Round 0, baseline:** test 0.62, 19.8 s/turn, 480 output tokens, 3.1 tool calls, $2.60 per run.
- **Round 1, a "when-to-search rule":** test climbed to 0.70, tool calls grew to 4.2 (1.4×), and a run cost $2.97 (1.1×).
- **Round 2, `effort=medium`:** test was 0.68, s/turn fell to 11.2, output dropped to 310 tokens (0.6×), and a run cost $1.40 (0.5×).

Read on test alone, round 2 is a step down from round 1. The other columns show that it ran at about half the baseline's price and in much less time per turn. The line under the table, which states the best round and the next thing to try, draws on both readings: round 1 leads at test 0.70, and the next experiment joins its rule with `effort=medium` and checks latency again.

The lite HTML report shows only the primary metric. In that setup the markdown table supplies the guardrail, perf, `$/run` and `spend` figures that this comparison needs.